During an inventory of outside AWS accounts, a developer at a coffee-roastery subscription business finds `915198916910` in a draft key policy and nobody remembers adding it. The draft is supposed to limit an AWS KMS key to the Claude workspace behind the brew-recommendation feature.

That account number belongs in the draft. The workspace-limited `AllowAnthropicCMEKCrypto` statement for Anthropic CMEK names its principal, the identity being granted permission, as the IAM role `anthropic-cmek-client-us` in AWS account `915198916910`:

```json
"Principal": {
  "AWS": "arn:aws:iam::915198916910:role/anthropic-cmek-client-us"
}
```

The developer keeps this ARN exactly as written. The workspace limit is expressed in the statement's `Condition` block, where the Anthropic organization ID replaces `<ORGANIZATION_UUID>` and the compartment ID of each permitted workspace replaces `<COMPARTMENT_UUID>`. Under those conditions the role may call `kms:Encrypt` and `kms:Decrypt`, and an unlisted workspace can't use the key.